**Q: My main Claude Code chat is on Opus, and it kicks off a reviewer subagent on Haiku. When that reviewer spawns helpers of its own, do they go back to Opus?**

By default, no. A nested subagent, one spawned by another subagent, follows its direct parent's model instead of the main conversation's. In your setup, all of these run on Haiku when the reviewer spawns them:

* A subagent that has `model: inherit` or has no `model` field
* The built-in Explore, Plan, and general-purpose subagents
* A fork

If one helper you defined should use something else, name that model in its `model` field:

```yaml
---
name: deep-checker
description: Investigates hard findings from a review
model: opus
---
```